A malware-analysis workbench at a verified organization is moving from Claude Mythos 5 to Claude Mythos 5.2, and its maintainer wants a list of what will stop working.

Four breaking changes from the Claude Fable 5 to Claude Fable 5.2 migration apply as written. Forced tool choice (`tool_choice` of `any` or `tool`) returns a 400 error, so use `auto` with an explicit instruction. Editing earlier turns invalidates `thinking` blocks, so code that builds `messages` itself keeps history append-only. The `computer_20251124` tool returns a 400 error everywhere except Amazon Bedrock, so declare `computer_toolset_20260801` and update the agent loop. Finally, with the advisor tool (beta), a Claude Mythos 5.2 executor, meaning the main model, needs `claude-mythos-5-2` or `claude-fable-5-2` as its advisor.

Claude Mythos 5.2 is limited to organizations verified through Anthropic's verification programs, so confirm access first.